**I've been using the Messages API for a while and want to see how anthropics/commerce-agents runs a turn. Which file should I read, and what will I find there?**

Read `turn.py` in the `commerce_common` package of Anthropic's anthropics/commerce-agents repository, which holds the Messages API turn helpers. They include user text, history compaction (for earlier models), eager tool dispatch, tool-result blocks, usage, the model-call log record, the transcript slice, and the stop reasons that end a turn together with their notice. Two names deserve attention. `StreamedRound` emits a round's `ui_partial` frames as the round streams, and it gives an error result for unparsed input. `round_closes_turn` applies to earlier models, where a round of rendered components and the chips ends the turn.